Step 6 of the month-end-prep skill in Anthropic's Small Business plugin is the owner sign-off, and the skill's approval gates tell Claude always to pause there before producing outputs. Any unresolved flags must be acknowledged or explicitly skipped. Another gate limits personal data: Claude is never to reproduce per-person pay, SSNs or bank numbers in the close package beyond the journal totals.